**I scripted creation of our Claude OpenTelemetry destinations. Is everything after that Console-only, like testing one or tearing it down?**

You can script the rest too. The telemetry destinations API, part of Claude's Admin API, manages destinations, which are the OTLP endpoints that receive Claude API spans. Alongside create, it has methods to list destinations, test one, change one and delete one, plus methods that add or remove a single workspace. Changes need admin credentials for your platform. On the Claude API, sign in to the CLI as an admin or send an `org:admin` token for a service account with the admin role. The API always refuses a Console Admin API key for changes to destinations, and it refuses other API keys by default.